An error result can show up on the primary thread's stream ahead of the call that it belongs to in Claude Managed Agents with async tools (beta). Check for an existing result, and leave such a call unstarted. The early result is a copy, written after you denied the call or the server closed it, and it might be absent if the originating thread is archived. Server-written results otherwise go to the subagent's stream, while the call itself is surfaced on the primary stream right away. These rules govern a subagent's call that waits on you.